A seed merchant's catalogue-writing tool needs a bar showing money spent against a limit for each job. The developer has been multiplying token counts by prices typed into a constants file.

Claude Managed Agents already reports both numbers on the session, the running instance of an agent. Cumulative consumption priced at public list rates is in `usage.list_cost`, an object shaped `{amount, currency}`. Its `amount` is an integer string in minor units, meaning cents, so the code parses the string and divides by 100 to display dollars.

The limit is held separately, in the session's `budget` object, which is the spend cap when one was set at creation. A budget's amount is in cents too: "500" is $5. An update can only change or remove the budget, so the developer should set a cap when creating any session that needs one.